The launch-watcher agent in Anthropic's claude-for-legal product-legal plugin has three privacy triggers that go beyond single vocabulary words. It is told to flag launch tickets that name a third-party vendor not on the approved list. It also flags tickets that contain country names, which the agent file links to jurisdictional expansion. A third trigger is a transition from "beta" to "GA" (general availability), for which the file's stated reason is that "commitments change".